**The skills directory of claude-code-playground**

The GitHub repository anthropics/claude-code-playground is a collection of Claude Code setups, skills and demos maintained by the Anthropic DevRel team. One of its directories, `skills/`, holds reusable skills that the DevRel team uses itself and that are not part of the official plugin marketplace.

The directory follows a simple layout. Every skill gets a folder of its own, and that folder has two kinds of content. The first is the skill itself, which consists of a `SKILL.md` file plus any supporting files. The second is a README, written on the basis of `_template/README.md`.

These skills carry the same status as the rest of the repository. The playground is not an official Anthropic product. Its entries are provided as-is, with no support and no guarantee that they still work. The repository's main README warns that examples may break as Claude Code, the Claude API and the models change, and it asks readers to treat the contents as "here is what we did", not "here is what you should do".

A skill's place in the directory is not necessarily permanent. The skills README says that skills there are shared as-is and may move later to one of two other GitHub repositories, anthropics/skills or anthropics/claude-plugins-official. It states this as a possibility.